**Q: We have a full custom design for the meeting screens in our iOS app. My plan is to build that custom interface first and wire up the Zoom Meeting SDK underneath it. That's the sensible order, isn't it?**

Not according to the partner-built Zoom plugin in Anthropic's knowledge-work-plugins repository. Its iOS Meeting SDK pointers page (`references/ios.md` in the meeting-sdk skill) recommends the reverse: "Start with default UI until basic join/start works." Use the default interface of the iOS Zoom Meeting SDK until your app can join a meeting and start one, and leave your custom screens for after that point. The same guidance also tells you to confirm the camera and microphone permission flows in your app, so check those as part of the integration work.